Recent developments, or ownership and M&A history, fill the fourth quadrant of a first-page company profile when the subject is privately held. If the company is publicly traded, that same lower-right space instead shows its stock price chart over one year along with its top shareholders. Claude follows this split when working under fsi-strip-profile, the investment banking strip profile skill that Anthropic keeps in the investment-banking plugin of the anthropics/financial-services repository on GitHub.